A 503 with no error code on a Compliance API project or file delete in the new projects experience leaves the outcome unknown: the delete might have run in part or in full. Retry it as you would after a timeout. The calls concerned are `DELETE /v1/compliance/apps/projects/{project_id}` and `DELETE /v1/compliance/apps/chats/files/{claude_file_id}`.